**Q: First time shipping stock to Amazon's warehouses, and I'm a bit lost on the order of things. Can Claude walk me through the whole process?**

The Amazon Selling Partner plugin, which connects an Amazon Seller Central account to Claude and is currently in beta, has a skill for this called `fba-inbound-management`. FBA stands for Fulfillment by Amazon, and "inbound" means inventory heading into Amazon's fulfillment network. The plugin's marketplace listing describes the skill as guiding a seller end-to-end through that process. The stages it names include creating an inbound plan, packing, placement, transportation, delivery windows and shipment confirmation, so the guidance runs from the first plan to confirming the shipment.